The only GitHub credential on Marisol's runner machine is an SSH key. She maintains tooling for a game studio, and the repository addresses handed to that machine all begin with `https://`, which her key can't authenticate.

Marisol's runner belongs to a Claude Code self-hosted environment, a public beta on Team and Enterprise plans that runs cloud sessions on machines inside her network. The runner flag `--git-ssh-rewrite <host>` covers two cases: git hosts that only accept SSH, and runner hosts like hers that have only an SSH key. She adds this to the runner command:

```
--git-ssh-rewrite github.com
```

Before cloning, the runner now rewrites `https://github.com/owner/repo` to `git@github.com:owner/repo`. The flag is repeatable, so she can list more than one host. One condition applies: SSH must connect without a prompt.